**Two jobs the SDK does automatically for a tool**

A Model Context Protocol (MCP) server has to know which tools it offers, and tool arguments benefit from validation. With the MCP Python SDK, both follow from how the function is written. Validation comes from the type hints on the parameters, as in `doc_id: str`. Registration comes from decorating the function, which in version 1 (`FastMCP`) means placing `@mcp.tool` above it:

```python
from mcp.server.fastmcp import FastMCP
from pydantic import Field

mcp = FastMCP("DocumentMCP", log_level="ERROR")

@mcp.tool(
    name="read_doc_contents",
    description="Read the contents of a document and return it as a string."
)
def read_document(
    doc_id: str = Field(description="Id of the document to read")
):
    ...
```